Speed matters to a freelance bookkeeping assistant, so it delivers each finished receipt scan at the first chance. One scan completes just as a response comes back paused, with an outside lookup still open. The request succeeds, and the developer assumes the timing is fine.

Acceptance by the Claude Messages API doesn't make it the right moment. The scan is a late result, a result for an async tool call sent after its first answer. When `stop_reason` is `pause_turn` and a server tool or MCP connector call is unfinished, the API accepts a late result alongside the paused response, but Claude might read it as text inside the other tool's output, tell the user about it, and wait. Send the paused response back with no `user` message after it, keep the scan queued, and deliver it after the next response that isn't paused.